**Q: Can I take a Claude Haiku 5.5 conversation, thinking blocks included, and continue it from a different API account with the reasoning intact?**

Only if the second account is linked to the first. On Claude Haiku 5.5, Claude Sonnet 5.5, Claude Fable 5.2, and Claude Mythos 5.2, a thinking block (the encrypted record of Claude's reasoning that the Messages API returns) is readable solely by the account that created it or by a linked account.

Linking happens automatically for accounts within one Claude Platform parent organization, AWS organization, or Google Cloud organization. From an unlinked account, the request still goes through, but the API drops that thinking, and the next response may be slower and use more tokens.